**Select a server** is the dropdown menu where you choose an MCP tunnel while creating a Claude Managed Agents session in the Claude Console. It appears on the card that opens when you click **MCP server** under **MCP servers** in the Create session dialog box. Tunnels sit at the top of its list. A tunnel is listed only if it belongs to the selected workspace and has an active CA certificate. MCP tunnels on Claude Platform are in research preview.